One hundred messages per chat is the default amount of recent history that a Claude Code assistant gets when it looks back through conversations with Anthropic's iMessage plugin. The results come from `chat.db` as threads marked DM or Group, each with a participant list and timestamped messages in oldest-first order. Passing a `chat_guid` focuses on a single chat, while leaving it out returns all allowlisted chats together. The tool that does this is `chat_messages`.